SEP-1577, titled Sampling With Tools, is a Model Context Protocol (MCP) Standards Track proposal created on 2025-09-30 that has since reached Final status. It added `tools` and `toolChoice` parameters to `sampling/createMessage`, the method an MCP server uses to request model output through the client. The proposal also named possible follow-ups that it left out of scope but took care not to preclude: streaming support, cache friendliness updates, agentic loops in which the client calls server tools by itself, clients exposing tools for servers to list and call, and simpler structured outputs.